**Why a new chat starts after clearing writing data in Claude for Outlook**

The current chat in Claude for Outlook contains scratchpad text, so clearing learned writing data replaces it with a new chat. A second pane keeps its own chat open; if that chat had read the scratchpad, it loses the ability to save the scratchpad from then on. Any ongoing read of the user's sent mail is either halted or prevented from saving results. These effects come from selecting "Delete what Claude has learned about my writing" under "Writing style" in the add-in's settings.